# Troubleshooting: the Claude Tag API won't accept a change

**Symptom.** A script tries to change a setting or a Bundle in Claude Tag (Claude working as a teammate in Slack), and the request doesn't go through. The Claude Tag API is in beta. Work through these checks in order.

**1. Is the organization on Claude Enterprise?** No other kind of organization can use this API at all.

**2. Does the organization have a restricted compliance configuration?** Zero data retention is one example. With such a configuration, the organization can send `GET` and `DELETE` requests and nothing else. If the failing call uses any other HTTP method, this limit explains the failure. The limit applies to the organization, so rewriting the request body won't lift it.

**3. Does the key have the right scopes?** The API uses an Enterprise Admin API key, which the primary owner creates. It needs `read:claude_tag`, and it also needs `write:claude_tag` to make changes.

**4. Is the beta header present?** Every request must carry `experimental-claude-tag-2026-10-21`. The SDK and the `ant` CLI add it for you, while hand-built HTTP requests must send it themselves.

**5. Is the right ID in use?** To change a channel's settings, send the `id` that this API gave the channel, such as `slch_011CZkZmRt4vNq8sHbYw2KdX`, and not Slack's channel ID.

**6. Is the target a Claude Tag Bundle?** A Bundle is a named set of access to your tools. The API can refuse a Bundle change, and acceptance depends on the Bundle rules and limits. Compare the refused change with those rules before sending it again.